`CMA_coordinate_specialist_team.ipynb` builds a heterogeneous team on Claude Managed Agents with the `multiagent` coordinator config. In this anthropics/claude-cookbooks notebook a coordinator runs three specialists with scoped toolsets to assemble a sales proposal: a web-search researcher, a file-reading librarian, and a rules-based pricer. It covers the `multiagent` field, the `thread_created` and `thread_message_received` event types, and why per-role tool scoping matters. An `advisor` roster entry is included, which the coordinator consults before writing.